**A correct federation rule, yet the setup is incomplete**

Issuer, claims and target can all be right in an Anthropic workload identity federation rule while one requirement of token exchange is still unmet: the service account that the rule targets must belong to the workspace named in the rule's `workspace_id`. In the Default Workspace that is already true, so nothing is called. For any other workspace, use the Claude Admin API in Python with an `org:admin` OAuth token, where `sa` is the service account object: `client.beta.organization.service_accounts.workspaces.add(sa.id, workspace_id="wrkspc_...", workspace_role="workspace_developer")`.